**Side by side: what an orchestrator sees and what a sandbox worker sees**

A Claude Managed Agents deployment on Claude Platform on AWS can involve two very different identities: an orchestrator that runs inference and manages agents, and a self-hosted sandbox worker that processes environment work. The AWS managed policy suited to each differs most in how much it can read.

| | Orchestrator | Worker |
| --- | --- | --- |
| Policy | `AnthropicLimitedAccess` | `AnthropicSelfHostedEnvironmentAccess` |
| Inference actions | All those in `AnthropicInferenceAccess` | None |
| Reads | `Get*`, `List*` | `GetEnvironment`, `GetSession`, `GetSkill` |
| Managed Agents writes | All of them | `ProcessEnvironmentWork`, `UpdateSession` |
| `CallWithBearerToken` (API key) | Yes | Yes |
| `AssumeConsole` | Conditional | No |

`AnthropicInferenceAccess` would not serve the orchestrator, which needs the actions for agents, sessions, environments, vaults, memory stores, webhooks and self-hosted environment work that `AnthropicLimitedAccess` adds. The worker's policy is the narrowest managed one sufficient for its job, and it goes on whichever principal the worker authenticates as.

The orchestrator's wildcards span all workspaces. They expose session conversation history, memory store contents, file contents, skill contents and batch results. They also show each agent and environment, every user profile in the account, usage and cost data for the organization, and the Activity Feed if the Compliance API is on.

Some values never come back through those wildcards. A vault can be read but its credential secrets cannot, and a webhook appears without its signing secret. Registered encryption keys show up as ARNs and metadata with no key material, while telemetry destinations omit their header values.